**The `'userSettings'` source for `updateSettings()`**

`'userSettings'` became an available source for `updateSettings()` in version 0.3.277 of the TypeScript Claude Agent SDK. This source is narrow: `effortLevel` is the only setting it accepts. The effort level passed through it is saved for the model that the session is currently using, in the same way that the `/effort` slash command saves it.